The RTMS quickstart in the Zoom plugin for Claude carried a note dated March 2026 with three points about Zoom Realtime Media Streams (RTMS). Transcript handshakes had come to support `src_language` plus `enable_lid`. The keep-alive tolerance of the media socket stood at about 65 seconds. RTMS also supported one selected participant camera stream at a time, by way of `VIDEO_SINGLE_INDIVIDUAL_STREAM` together with `VIDEO_SUBSCRIPTION_REQ`.